**Four ways an in-house CA file can miss the tunnel rules**

A file may hold more than one certificate, exceed 8 kB, use an encoding other than PEM, or fall outside its validity period. Each breaks a requirement. So does a `BasicConstraints` extension that lacks `CA:TRUE` or the critical flag, an absent `SubjectKeyIdentifier`, or a `KeyUsage` without `keyCertSign`. These conditions make up the format and extension requirements for the CA (certificate authority) certificate of MCP tunnels on Claude Platform (research preview), and they apply when you issue certificates from your own PKI.